Support agents at a bike rental company log in successfully when they add the ticketing connector in claude.ai, but the connector never shows as connected. The ticketing MCP server is behind a Claude Enterprise MCP tunnel.

The usual cause is a token endpoint that Claude can't reach, so the token exchange should go through the tunnel:

1. Route the authorization server through the tunnel.
2. With an Owner, set the Tunnel OAuth configuration so that the route's tunnel hostname is in **Token endpoint** and in any **Registration endpoint**.
3. During a sign-in, confirm in the proxy's log that the token request arrives and that the authorization server answers it.

Members have to connect again after these steps, so the developer should tell the support agents to redo the connection.